**If I catch `PermissionDeniedError` in the Anthropic SDK, do I know which linked billing error occurred?**

Not yet. Outside Go, an SDK error class corresponds to an HTTP status and covers every error with that status: `PermissionDeniedError` for `403`, `PaymentRequiredError` for `402`. After catching it, read the error's `error_code` (`errorCode` in TypeScript) to learn whether you have, say, `user_profile_billing_not_authorized` or `user_profile_not_billable`. Some languages name these classes differently, and Go uses the single type `*anthropic.Error`, where you check `StatusCode`.

If you stream replies under linked billing (beta), also plan for `linked_organization_billing_unavailable`, which can arrive inside the streamed reply itself.